Logging a link to each run's trace is a matter of filling in a URL, in an application built on Claude Managed Agents. Two parts vary: the workspace and the session ID. A key in the Default workspace keeps the word `default`, whereas a key in any other workspace requires substituting its workspace ID there. With `session` holding the created session in TypeScript, the trace address is:

```typescript
const traceUrl = `https://platform.claude.com/workspaces/default/agents/sessions/${session.id}`;
```